**Q: Zoom Apps SDK: npm package name? How big is the API?**

The package is `@zoom/appssdk`, published on npm. It supplies JavaScript APIs for web apps that run in Zoom's embedded browser, meaning apps that load inside the Zoom client. On size, the zoom-apps-sdk skill, part of the partner-built Zoom plugin in Anthropic's knowledge-work-plugins repository, describes its API reference as covering "100+ SDK methods". You install the Zoom Apps SDK with:

```bash
npm install @zoom/appssdk
```

The skill gives https://appssdk.zoom.us/ as the SDK reference and https://developers.zoom.us/docs/zoom-apps/ as the official documentation.